`stop_reason.type` and `stop_details` each have a blind spot on the `session.status_idle` event of Claude Managed Agents (beta). That event closes a turn that a safety classifier refused, yet `stop_reason.type` can read `"end_turn"` for such a turn. The second field has its own gap: `stop_details` can be `null` on a refused turn, leaving no `type` to read. Since each field can fail to show a refusal, a handler checks both and treats the turn as refused when `stop_reason.type` or `stop_details.type` equals `"refusal"`.